**Our stock system isn't among the connectors the Small Business plugin's restock skill names. I'm guessing there's still a supported way to bring it in?**

There is. The restock skill in Anthropic's Small Business plugin calls its named connectors "the tested paths, not a wall." If the owner wants to use a tool that isn't connected or listed, the skill tells Claude to offer `build-connector`. That skill checks the connector directory first and otherwise connects through Zapier, never hand-building against a raw API.

Once the connection exists, your tool joins the restock flow like any other optional connector. It works under the same approval gates, so purchase orders and vendor emails still wait for the owner's yes.